**Q: One of our escalation contacts changed. I assume the Employment Legal plugin for Claude lets me fix that without going through the entire setup again?**

Yes, that is the purpose of the customize skill. In the Employment Legal plugin, customize offers guided customization of your employment practice profile, so you can change one thing without re-running the whole cold-start interview. The cold-start interview is the plugin's initial setup, which learns your jurisdictional footprint and escalation rules. Escalation contacts are among the items that customize can adjust. Others include the jurisdictional footprint, meaning the states and countries where you have employees, and the risk posture.